# Releasing Native Resources in C# Apps Built on the Zoom Video SDK

The Zoom Video SDK for Windows is native C++, so C# apps use it through a wrapper. The samples covered by the Zoom plugin's UI Integration Guide, in anthropics/knowledge-work-plugins, show this arrangement. Inside the `videosdk-windows-dotnet-desktop-framework-quickstart` folder, `ZoomVideoSDK.Wrapper` is the shared C++/CLI bridge, `ZoomVideoSDK.WinForms` is a C# WinForms app using Raw Data, and `ZoomVideoSDK.WPF` is a C# WPF app using BitmapSource. A fourth project, `ZoomVideoSDK.Win32`, is native Win32 with the Canvas API.

The guide's production checklist gives three rules that bear on resources and failures. An app should track and clean up all native handlers, implement `IDisposable` with a destructor or finalizer, and wrap all SDK calls in try/catch.

A small case of explicit release appears in the guide's recommended WPF method, `ConvertBitmapToBitmapSource(Bitmap bitmap)`. It returns null when given a null bitmap, and otherwise acquires a handle that must be freed:

```csharp
IntPtr hBitmap = bitmap.GetHbitmap();
try
{
    var source = System.Windows.Interop.Imaging.CreateBitmapSourceFromHBitmap(
        hBitmap,
        IntPtr.Zero,
        Int32Rect.Empty,
        BitmapSizeOptions.FromEmptyOptions());
    source.Freeze();
    return source;
}
finally
{
    DeleteObject(hBitmap);  // Prevent GDI handle leak
}
```

Inside the `try` block the handle becomes a `BitmapSource`, and `Freeze()` makes that object safe to use across threads in WPF before it is returned. The `finally` block then calls `DeleteObject(hBitmap)`, which prevents a GDI handle leak. That function comes from `gdi32.dll` and is declared like this:

```csharp
[DllImport("gdi32.dll")]
private static extern bool DeleteObject(IntPtr hObject);
```